**I added a second repo to my Claude Code session with `/add-dir`. I believe `/diff` now separates the changes by repo. Correct?**

Correct. With an update from the week of December 14–18, 2026, `/diff` in Claude Code shows one tab per repository in the session, and a repository added through `/add-dir` gets a tab of its own. The same update made `/diff` work in sessions that were started in a folder holding several repositories. Anthropic announced both changes in its changelog post dated Dec 19, 2026.